**A Slack post I can see in the channel isn't in the Claude Tag transcript. Did my pagination drop it?**

I followed `next_page` until it was `null` on the Compliance API remote session messages endpoint, so I thought I had everything. We're on Claude Enterprise.

**Answer:** Your pagination may be correct. Claude doesn't receive every Slack post, so the Claude Tag transcript that the remote session endpoints return is not a complete record of the channel. A transcript is the record of one conversation with Claude: user prompts, assistant responses, and tool calls and results. It also doesn't include every message that Claude did receive. If you need every post from the channel, keep your Slack history as well.